Each file touched while producing a new version of a Claude app for a `/claude-api build-eval` eval has to be saved twice in that version's variant directory: once as it was and once as it became. The later copy keeps the plain file name, and the earlier copy gains `.before` ahead of the extension. An edited `tools.py` in `v2` is therefore stored like this:

```text
v2/tools.before.py
v2/tools.py
```

These are the snapshot pairs, written generally as `<name>.before.<ext>` + `<name>.<ext>`, and they apply to non-baseline variants.